**Troubleshooting: a streaming relay shows thinking titles but breaks follow-up requests (Claude API)**

A relay sits between the Claude API and a browser. It forwards stream events, shows thinking titles to indicate what Claude is working on, and rebuilds each assistant message for the next request.

**Titles aren't available.** Setting `display` to `"titles"` in `thinking` requires the `thinking-display-titles-2026-12-01` beta. With the beta in place, only streaming requests receive titles, and a block without one is normal.

**The follow-up returns a 400 about an invalid signature.**

```text
messages.{i}.content.{j}: Invalid `signature` in `thinking` block
```

Each thinking block has a signature, and this one reached the API truncated, altered, or empty. In a stream the relay must not lose the `signature_delta` event. Replace custom assembly with the SDK's helper, which builds the message and retains that event, and store the signature in full.

**The follow-up returns a 400 about a required field.**

```text
messages.{i}.content.{j}.thinking.signature: Field required
```

Here the relay constructed a new block and left the signature out. Thinking blocks can't be composed by hand, so patching the rebuilt block is the wrong route. Return the block that the response delivered. A block with a signature and no text is still valid and goes back like any other.

**Neither fix works.** Contact support with two items: the `request-id` header from the response, and the error message copied from start to end.